# Troubleshooting Claude Desktop bootstrap authentication

These entries apply when Claude Desktop gets its configuration from a bootstrap server, an HTTPS endpoint your organization hosts.

**PKCE sign-in fails and you registered `localhost`.** With a separate identity provider, the app's default redirect is `http://127.0.0.1:<port>/callback`, so register the URI with `127.0.0.1`. When the provider accepts nothing but `localhost`, set `redirectHost` inside `bootstrapOidc` to `localhost`, then register `http://localhost/callback`. If a redirect port is set, register `http://localhost:<port>/callback`.

**The host is right, but the port settings may not be.** Compare them with your provider:

| Provider | Registered URI | Redirect port field |
| - | - | - |
| Okta, **Native** application | `http://127.0.0.1:53180/callback`, or any other fixed port | The registered port |
| Microsoft Entra ID, **Mobile and desktop applications** | `http://127.0.0.1/callback` | Empty, as any local port is allowed |
| Other OIDC | `http://127.0.0.1/callback` | Only when exact-port match is enforced |

**You want to confirm a PKCE fix before deploying.** Click **Sign in** on the **Bootstrap config URL** card. Once you authenticate, it shows which keys the server returned. Then use **Export** to produce what your MDM expects, for example `.mobileconfig` or `.reg`.

**The ADMX template contains none of your settings.** ADMX templates hold no values. Enter them in the management console.

**A headers-only deployment shows a sign-in prompt at launch.** In request-headers mode (`bootstrapHeaders` or `bootstrapHeadersHelper`), a `401` or `403` at launch triggers that prompt, and it can succeed only if the server implements the device-code grant. Reserve those statuses for a credential that is genuinely unusable. The same statuses make the app drop cached helper output, so the next background check or relaunch runs the helper again. On a background check there is no prompt: the running configuration stays and the app retries at the next check.